**What do I put as the resource in an IAM policy for Claude Platform on AWS?**

Use the workspace ARN. Workspaces are the primary IAM resource on Claude Platform on AWS, so an AWS IAM policy allows or denies access to a particular workspace by naming its ARN. The pattern is:

```text
arn:aws:aws-external-anthropic:{region}:{account-id}:workspace/{workspace-id}
```

Filled in for a workspace in `us-west-2` under account `123456789012`:

```text
arn:aws:aws-external-anthropic:us-west-2:123456789012:workspace/wrkspc_01AbCdEf23GhIj
```

You don't need to look up a separate IAM identifier. The resource segment carries the same `wrkspc_`-prefixed ID that your API calls send in the `anthropic-workspace-id` header, which in this example is `wrkspc_01AbCdEf23GhIj`.